**Briefing: NRI's Session at Code w/ Claude 2026**

Code w/ Claude 2026 includes a session titled "How NRI picks models with business-task benchmarks: A continuous eval loop for enterprise adoption." The speaker is Yuki Kitamura, General Manager, who shares NRI's evaluation-first approach to enterprise adoption.

*What NRI does.* According to the session's description, NRI evaluates models continuously and from a business perspective. Its evaluations span industries and business types, and they go beyond standard benchmarks for large language models (LLMs). The stated purpose is practical: for each release, NRI aims to give its clients the right model. In the session title, "eval" is short for evaluation, and the "continuous eval loop" refers to this ongoing practice.

*NRI's background with Claude.* The description credits NRI with two things. It assessed whether Claude was suitable for enterprise use from the earliest stages, and it became one of Japan's first certified Amazon Bedrock resellers. The claim is that NRI was among the first such resellers in Japan, not that it was the single first.

*What the session covers.* Kitamura presents the evaluation-first approach against that background. The material includes frameworks for evaluation-driven design in the agentic era, so the session addresses both how NRI selects models for clients and how evaluation can drive design.